Anthropic's guide "Claude for the legal industry" includes an adoption roadmap describing the sequence that most successful Claude rollouts in legal organizations follow. The team first lays the foundation for a pilot program. It then runs a pilot with a focused practice group, and finally scales out to the rest of the legal department or firm. The guide says these three phases are mapped out in Anthropic's recommended Claude Cowork adoption playbook.